**Q: Skyline tutorial screenshots: what did Claude Code contribute?**

Skyline, the MacCoss Lab's open source protein analysis software, has 2,000+ tutorial images. According to Anthropic's article on the lab, screenshot reproduction for those images became fully automated and nearly 100% reproducible. The lab extended the system with Claude Code to add two features: diff-only views and pixel change amplification. Claude also wrote an MCP server in C# so that it can "see" these diffs. MCP integrations are what principal developer Brendan MacLean recommends building where Claude needs access to real data, and in this case the data is the set of screenshot differences.